An agent in Claude Managed Agents (beta) gets files to work on when you upload or mount them as session resources. Pointing at a directory on your own machine is the Claude Agent SDK's approach, where the SDK runs in a process you operate. If your existing code sets `cwd` or `add_dirs` (named `additionalDirectories` in TypeScript), those are the options that session resources take over from.